A platform engineer named Dana wrote a plugin that encodes her company's release checklist. It only makes sense to her coworkers, since it names their internal services and conventions. So far she has been emailing a zipped folder whenever something changes, and she wonders whether submitting it to Anthropic's public catalog is the only tidier option.

It isn't. Anthropic's directory, the catalog of plugins and connectors people browse inside Claude, is for public listings, and there are two ways to share a Claude plugin without one. Dana can distribute it through her own marketplace for Claude Code, or she can roll the plugin out to her whole organization. Either route gets the plugin to colleagues without placing it in front of everyone who browses claude.ai/directory. If she later builds something outsiders would want, a directory submission is available on paid plans.